Priya, an IT administrator at a state agency, set up Claude Desktop on her own laptop by typing the connection address into the app. Now four hundred staff need the same setup, and visiting each desk is not practical.

For a production rollout of Claude Desktop with Claude for Government, she should use the agency's device management system, for example Intune, Configuration Manager, or Jamf. Two things go through it: the Claude Desktop installer and the configuration profile that tells the app where to reach Claude for Government. The installer alone is not enough, because a fresh install connects to claude.ai. The management system installs the app with elevated rights, so end users need no administrator rights. Where possible, Priya should deploy the configuration before the app, so that users land directly on the Claude for Government sign-in screen at first launch.